The organization API key and the environment key are both accepted by the queue statistics and stop endpoints of self-hosted Claude Managed Agents (beta). The recommended choice is the organization API key, used from a machine other than the worker host. Placing that key on the worker host as `ANTHROPIC_API_KEY` is the mistake to avoid, since agent tool calls then have access to a credential scoped to the whole organization.